**In what order do we do things when a customer will hold their own EFS bucket and key?**

Approval comes first, then the bucket and key. A customer who holds them must be eligible for Enterprise Frontier Safeguards (EFS), and it makes no difference whether your offering is promptable, meaning that end users can send Claude open-ended prompts and get open-ended output.

Onboard the customer as far as Anthropic's approval: check their eligibility on your own systems, mark their user profile (the API record that identifies their requests) as eligible, and wait for Anthropic to approve or decline it. After approval, set up the customer's bucket and key. If Anthropic told you that your customers apply directly, you don't check or mark them. EFS for customer traffic is in beta.